Every night, a script for a meal-planning service pushes each household's food preferences to the place where its agent keeps long-term notes. The developer planned to repeat the same "add" call with new text each night and assumed the old note would be replaced.

That assumption fails with memory stores, the beta Claude Managed Agents feature for keeping information across sessions. The create call, `POST /v1/memory_stores/{memory_store_id}/memories`, never overwrites a memory that already exists. Changing one requires the update endpoint, `POST /v1/memory_stores/{memory_store_id}/memories/{memory_id}`, which addresses the memory by ID. The script should therefore create on the first night and update afterwards. In the Python SDK, where `mem` is the existing memory and `store` is its store:

```python
client.beta.memory_stores.memories.update(
    memory_id=mem.id,
    memory_store_id=store.id,
    content="Prefers vegetarian dinners on weekdays.",
)
```